Version 4.16336.0 is the minimum Claude Desktop release an organization needs if it runs the app through a third-party provider and wants Claude to create an editable design or slide deck. That capability arrived in beta, as recorded in Anthropic's Claude changelog on November 19, 2026, under the title "Design and Slides in beta on Claude Desktop with a third-party provider."